A finance director is reviewing a proposal to automate part of the help desk. He has two questions: how many tickets will the tool close on day one, and how high could that share go?

Anthropic's case study on Intercom gives both figures for Fin, Intercom's AI customer service agent powered by Claude. Fin achieved a 51% average resolution rate out of the box, meaning before any customization or tuning. At the top end, Fin resolved up to 86% of a customer's support volume with human-quality, personalized responses.

The director should keep the two numbers apart in his budget. The 51% is an average with no tuning applied, while the 86% is an "up to" figure, the upper end of the reported results rather than a typical one.